**Marketplaces**, a tab or page in the **Organization settings** of a Claude Team or Enterprise organization, lists each plugin marketplace you add. A marketplace is a source that the organization's plugins come from, such as a synced repository or one of Anthropic's catalogs. The plugins from an added marketplace show up on the **Inventory** tab of **Plugins & skills**, or on the **Plugins** page in the layout that has one.